**Q: So after a revision in k12-lesson-differentiation, Word files get rebuilt, but other formats only get the changed bits updated?**

That's right. In Anthropic's k12-lesson-differentiation skill, Claude first edits `differentiation.json`, the baseline file for the teacher plan and three tier documents, and then carries the change into the documents the way its output path's file says. For Docs and canvas, only the parts and pages whose content changed are updated. Word documents are re-rendered. The path file is the one Claude chose when it built the set: `rendering/claude-artifact.md` if Design was in the artifact tool's type list, and `rendering/docx.md` otherwise.